An IT support lead named Farida is updating her help desk's notes and finds two differently worded screenshots of what looks like one problem in Claude Code. One reads:

```text
spend limit reached (daily; resets 2026-08-09 00:00 UTC)
```

The other reads `spend limit reached · resets Nov 30, 4pm (America/Los_Angeles)`. Both come from a Claude apps gateway, and both mean that the user reached a spend cap that the gateway operator set. The difference lies in the version of the gateway server. From v2.1.225 until v2.1.319 on the gateway server, the message named the cap's period, here `daily`, together with its reset time. Farida can file both screenshots under one entry and note that the parenthesized form with a period belongs to that range of gateway server versions.